Suppose Claude uses a tool in a claude.ai chat to build a slide deck, a spreadsheet or a PDF. A Claude Enterprise organization that retrieves the chat with the Compliance API's Get chat messages endpoint typically finds such tool-created output on an assistant message. User attachments are listed under `files`, while files that the assistant made through tool use are listed in the `generated_files` array.